Priya, an analytics lead, is tidying up her company's Claude plugins and has lost track of which one was picked to hold the team's approved data queries. Rather than opening each plugin, she can read the Claude Compliance API's effective settings with `GET /v1/compliance/organizations/{organization_id}/settings`.

The string setting `claude_data_certified_queries_plugin_id` gives the ID of the plugin chosen to store the organization's Claude Data certified queries. Priya should read the result carefully. An ID in the response does not prove the feature is active: it still comes back when certified queries are turned off, and it still comes back after the plugin has been deleted. A null value has two possible causes as well. Either no plugin is chosen, or one was chosen and its ID was not recorded.